**Q: I'm new to this. Someone told me to ask for an "agent runtime" when our project kicks off. What exactly am I asking for, and from whom?**

You are asking for three things, according to the week-one request list in Anthropic's article "Don't let infrastructure slow down your agent build." The first is a place to run the agent, usually a sandboxed container. The second is the agent harness, and the third is the infrastructure that starts and manages runs. Platform and security teams usually own this request. The step that can slow it down is the security review of the sandbox and of its outbound network access. The article says both the evaluation agent and the production agent should run there.